**Forced `tool_choice` is unavailable on eight advisor tool executors**

Forced `tool_choice` cannot trigger a call to the Claude API's advisor tool (beta) when the executor, the request's top-level `model`, is one of the models that reject it:

- `claude-fable-5-2` and `claude-mythos-5-2`
- `claude-fable-5-1` and `claude-mythos-5-1`
- `claude-opus-5-6` and `claude-opus-5-5`
- `claude-sonnet-5-6` and `claude-sonnet-5-5`

With these executors, the way to obtain a consultation is a nudge in the prompt, that is, wording that tells the model to call the advisor.